**Q: If I upload my own skill to Claude at work, nobody else can see it at all, right?**

That's only partly true. Your colleagues can't see a custom skill you upload (a skill that teaches Claude your own workflow) until you share it with them. Admins, however, can see the names of uploaded skills and their sharing status even when you haven't shared anything.

On Enterprise plans, visibility goes further: your organization can download the skill's files using an Enterprise Admin API key. An unshared skill is hidden from coworkers, but on an Enterprise plan its contents are still accessible to the organization.